No bracketed extra belongs in the install command when Microsoft Foundry is your route to Claude from Python. A developer used to typing `pip install "anthropic[bedrock]"` or `pip install "anthropic[aws]"` might look for a Foundry counterpart, but a plain `pip install anthropic` is sufficient. Among the six platform clients in the Anthropic Python SDK, only the Foundry one works this way. Its name is `AnthropicFoundry`, and this line imports it:

```python
from anthropic import AnthropicFoundry
```